**My friend has Claude Science and I don't see it anywhere. Is it supposed to be on every Claude account?**

No. Claude Science requires a paid Claude plan, so it won't be available without one.

A paid plan doesn't always settle it, either. If you use Claude through a Team or Enterprise plan and can't find Claude Science, ask an Owner of your organization whether it has been turned on for the organization. There's also a chance that your organization can't get it at the moment: Claude Science is still in beta, and some Team and Enterprise organizations don't have access to it yet.